Standing in a pharmacy queue, data analyst Hana reads an approval request on her phone: "Claude wants to run Bash: Run shell command." She has no idea what she'd be agreeing to.

Her homemade bridge is a Claude Code channel, an MCP server that uses permission relay to forward tool approval prompts to chat. It prints only the `description` field. For Bash, when the model gives no description, that field is just the constant `Run shell command`, with no command detail. The tool's actual arguments are in `input_preview`, so the handler should render it whenever there's room:

```ts
send(
  `Claude wants to run ${params.tool_name}: ${params.description}\n` +
  `${params.input_preview}\n\n` +
  `Reply "yes ${params.request_id}" or "no ${params.request_id}"`,
)
```

In this TypeScript, `send()` is her outbound function and `params` is the request. Both text fields should be treated as untrusted. Channels are a research preview, and Team and Enterprise organizations must enable them.